An energy-analytics firm wants long-running Claude agents that keep state and work in hosted sandboxes. It has accounts on AWS, Google Cloud, and Microsoft Azure, and it would like to buy through one of them.

Claude Managed Agents matches the goal: its beta Agents, Sessions, and Environments APIs define agent configurations, run stateful sessions in managed cloud sandboxes, and configure sandbox templates. Besides the first-party Claude API, it is available through three cloud platforms:

- Amazon Bedrock
- Claude Platform on AWS
- Claude Models on Google Cloud (Anthropic managed)

On AWS the firm has two choices. On Google Cloud it needs the Anthropic managed platform, since Claude Models on Google Cloud (Google managed) is not on that list. Microsoft Foundry, the Azure route to Claude, is not on it either.